**Q: I'm new to this. If Claude edits my Riverside videos, does it have tools for things like my branding, the layout, and text on screen?**

It does. The Riverside connector in the Claude marketplace includes a group of layout, branding and overlay tools. Branding is handled by `editing_apply_brand` and `editing_get_brand`, while `editing_apply_smart_layout` and `editing_get_layout` deal with layout. For elements placed over the video, the connector lists `editing_add_lower_third`, `editing_add_text_overlay` and `editing_insert_overlay`. Caption presets have their own tool, `editing_get_captions_presets`. Riverside's listing names adding captions and branding among the things Claude can do once the connector is connected.